# When a Claude Code setup works by hand but not in CI

A Claude Code task can work in a terminal session and then act differently in a script or CI job. Two limits of unattended runs explain this: permissions you approved interactively aren't carried into the run, and an MCP server (a connection to an external tool such as Linear or Slack) has no way to show its OAuth prompt. The recommended setup is to authenticate with an API key and give MCP servers env-var tokens. Both limits belong to non-interactive mode, the `-p` flag:

```bash
claude -p "your prompt"
```